**Q: A teammate's script sets `ANTHROPIC_PROFILE=staging`, a profile that isn't on my machine, yet `ant` works for me. With `--profile staging` it fails. Why the difference?**

The latest version of `ant` treats the two differently, assuming no key or token is piped to the command. When `--profile` names a profile that doesn't exist, Claude API requests fail. When `ANTHROPIC_PROFILE` names a missing profile, requests fail too, except when `ANTHROPIC_API_KEY` or `ANTHROPIC_AUTH_TOKEN` is set. You evidently have one of those exported, and requests are using that credential.

`ant profile list` shows the profiles you have. To create the missing one, run `ant auth login --profile staging`.